First use, not construction, is when a C# client with no credential in code searches for one under Anthropic SDK v13 and Claude API version `2026-10-21`. The order runs from `ANTHROPIC_API_KEY` to `ANTHROPIC_AUTH_TOKEN` (a single stderr warning appears if both are set), then the profile variable, the workload identity federation variables and the active profile on disk. One error moved as a result. The initial request now throws, where the constructor used to, when a nonexistent profile is named in `ANTHROPIC_PROFILE`.